Seventy-four tasks attempted twice give 148 attempts per model, and the unadjusted fraction that passed is the reported score. One run taken alone can land 5 to 11 points away. The Claude Opus 5.5 system card reports a different measurement, version 4.0 of the benchmark run in Claude Code at `max` effort, and the two cannot be set side by side; the public leaderboard is also ruled out as a comparison. These cautions apply to Anthropic's August 2026 results on Terminal-Bench version 3.0, run on Claude Managed Agents.